**Design note: an input-cost dashboard for Claude API traffic**

Our dashboard needs three series for input tokens, because the Claude API splits them three ways once prompt caching is in use. Prompt caching stores a prefix of the request so that later requests with the same prefix can reuse it. Each response from the TypeScript SDK reports the split in `response.usage`.

```typescript
const row = {
  uncached: response.usage.input_tokens,
  written: response.usage.cache_creation_input_tokens,
  read: response.usage.cache_read_input_tokens,
};
```

*Uncached series.* Despite its general name, `input_tokens` covers only the tokens that bypassed the cache. They are billed at full cost. Plotting this field alone as "prompt size" would hide everything that was cached.

*Written series.* `cache_creation_input_tokens` is the number of tokens stored in the cache. A write is dearer than plain input, at roughly 1.25x, so the dashboard weights this series accordingly.

*Read series.* `cache_read_input_tokens` counts tokens served from the cache. They cost less than uncached input, but the price differs by model. The dashboard therefore keeps a per-model rate and does not hard-code a single multiplier.

*Alert.* One condition deserves a page to the owning team: the read series is zero over repeated requests whose prefix is supposed to be identical. Caching is a prefix match, and any changed byte invalidates everything after it, with no error to show for it. The alert text lists the usual causes so that the on-call developer knows where to look:

- `Date.now()` interpolated into the system prompt
- a UUID in the system prompt
- object keys serialized in a non-deterministic order
- a tool set that varies from request to request